Admin API keys and tokens are the Claude Platform credentials for managing an organization, which includes tasks such as inviting members and reading usage. They are separate from the credentials that code uses to call Claude, for example to send a message. That job belongs to CLI sign-in, Workload Identity Federation, App Attest or a Developer API key. An Admin API key can't call Claude.